An orchestra's librarians ask Claude which scores are on loan, and rehearsals don't pause for maintenance. The developer updating that link has a second set of containers half running: the new proxy logged `mcp-proxy listening`, and she wants to bring up the rest.

She is midway through the no-gap Docker Compose change for an MCP tunnel in Claude Enterprise, in which a second Compose project starts before the first stops. Next comes the new tunnel client. In the same shell, where `NEW` holds the second project's name, she runs:

```bash
docker compose -p "${NEW:?}" up -d && sleep 5 && docker compose -p "$NEW" logs tunnel-client
```

The log has to pass two tests: `relay authenticated` appears, and no `at capacity` line does. If either fails, she removes the project with `docker compose -p "${NEW:?}" down` and undoes or corrects her edit immediately.